The math-proof skills from Anthropic can run unattended in Claude Code with the problem stored in a file, and `solo` works the same way as this `siege` example:

```
claude -p "/math-proof:siege problem.md" --model claude-opus-5-5 --effort high \
  --dangerously-skip-permissions
```

The README attaches a caution. The `siege` judge sub-agent runs model-written Python through Claude Code's shell tool on the user's machine, so `--dangerously-skip-permissions` should be used only in a disposable container or VM, as a non-root user. Otherwise the user should approve its commands by hand.